Each SMS that a farmer sends to an agronomy helpline must get exactly one text back. The developer, who uses Claude Sonnet 5.6, wants refused questions tried on other models but worries about receiving several replies to merge.

No merging is needed with server-side fallback, a beta on the Claude API and Claude Models on Google Cloud (Anthropic managed). After a safety classifier refuses, the API retries on another model and returns one response to the caller, however many models it tried.

The request carries the beta `server-side-fallback-2026-07-01` and a `fallbacks` field. A list holds one to three models, which run in order with one attempt each. The value `"default"` goes one level deep. That single response can still be a refusal, for example when the model that `"default"` selected declines too or the category is excluded, so the helpline needs wording for that case.